**Key configuration files in anthropics/financial-services**

`marketplace.json` is the marketplace manifest of the anthropics/financial-services repository, and it registers all plugins with their source paths. `plugin.json` holds a plugin's metadata: name, description, version and component discovery settings. `mcp-categories.json` contains the canonical MCP (Model Context Protocol) category definitions shared across plugins. Files matching `*.local.md` hold user-specific configuration and are gitignored, so Git does not track them.